Section 10.1.8, Quality Assurance and Quality Control, of the NIH/FDA clinical trial protocol template in the clinical-trial-protocol skill from Anthropic's healthcare repository states: "Regular monitoring and an independent audit, if conducted, must be performed according to ICH GCP." The abbreviation stands for International Conference on Harmonisation Good Clinical Practice. The statement is followed by a cross-reference to Section 10.1.7, Clinical Monitoring.